At a design agency with several Slack workspaces, operations lead Kwame finds that Claude Tag is off in a project channel that stores no on or off value of its own. He believes the workspace is deciding it and wants an identifier for that workspace.

Anthropic's Terraform provider, in public beta, answers this through the `anthropic_beta_claude_tag_slack_channel` resource. Its read-only `sources` attribute reports the settings level each setting comes from, and the `slack_workspace` level has a read-only String attribute, `slack_workspace_id`. This is the workspace's identifier, and it starts with `slws_`.

```
sources.enabled.slack_workspace.slack_workspace_id
sources.environment_id.slack_workspace.slack_workspace_id
```

Kwame reads the `sources.enabled` path. If he then wants Claude on in that one channel, he sets `enabled = true` in the channel's `settings`, because `true` on a channel turns Claude on even when its workspace stores `false`.